A family law attorney gets called into court in the middle of setup and does not want to repeat her answers tomorrow. In the cold-start interview of the `legal-builder-hub` plugin (anthropics/claude-for-legal), she can say "pause", "stop" or "let me come back to this". The skill then tells Claude to write a partial configuration to `~/.claude/plugins/config/claude-for-legal/legal-builder-hub/CLAUDE.md` with this comment at the top:

```
<!-- SETUP PAUSED AT: [section name] — run /legal-builder-hub:cold-start-interview to resume -->
```

Unanswered fields receive `[PENDING]` markers, which are distinct from `[PLACEHOLDER]`. When she runs `/legal-builder-hub:cold-start-interview` again and setup finds the paused config, Claude is to welcome her back, name the section where she stopped, confirm that her earlier answers are saved, and offer to pick up there or start over. Questions she already answered are not asked again.